The `supplier-escape-to-alternate-source` chain in Anthropic's Claude for Manufacturing plugin has as its headline metric the time from escape to alternate-source RFQ (request for quotation) issued. An escape here means containment has placed parts at or past a customer. One skill cannot own the metric, because root cause analysis sits in the middle of the window and can take days or weeks. The chain therefore measures it in two segments, which needs three timestamps.